A production manager at a small machine shop uses several of the Claude for Manufacturing plugin's workflows and wonders why the summary pages from quoting, quality and maintenance runs all follow the same conventions. The answer is a shared file in the plugin, `command-center.md`, in the `anthropics/claude-plugins-official` repository. It defines the shape of a command-center page, which is the page that a run feeds. There are four such pages: Sales, Quality, Operations and Supply Chain. Every chain, meaning each of the plugin's numbered workflows, carries a `Command center:` line that names its page. The shape is defined once in that file so that five skills do not each invent their own. To learn where a given run's results appear, the manager can read that chain's `Command center:` line.